**Q: I'm rendering citations live while streaming from the Claude Messages API. Do they all arrive in one fixed shape?**

They don't. Citations arrive in `content_block_delta` events whose `delta` has the type `citations_delta`, and the `citation` field of that delta can be any one of five object types:

1. CitationCharLocation
2. CitationPageLocation
3. CitationContentBlockLocation
4. CitationsWebSearchResultLocation
5. CitationsSearchResultLocation

Your renderer should treat `citation` as a union of those five. Watch the spelling when you match type names: the first three begin with the singular "Citation", and the two search-result types begin with the plural "Citations". The payload field itself is the singular `citation`, even though the delta type is `citations_delta`.